An agent that already works does not have to keep running on loop code that your team wrote and maintains. Whether it was built as a custom Messages API loop or with the Claude Agent SDK, there is a migration path to a Claude Platform feature in which managed infrastructure takes the place of the hand-written loop. That feature is Claude Managed Agents, which is in beta.